The anti-refactoring prompt for Claude Fable 5 prevents tidying and refactoring that nobody requested, which can occur at higher effort (the setting that trades intelligence against latency and cost). It opens with these sentences:

```text
Don't add features, refactor, or introduce abstractions beyond what the task requires. A bug fix doesn't need surrounding cleanup and a one-shot operation usually doesn't need a helper. Don't design for hypothetical future requirements: do the simplest thing that works well. Avoid premature abstraction and half-finished implementations.
```